**In our monorepo lots of folders have their own CLAUDE.md. I assumed Claude Code slurps up every one of them the moment it starts. True?**

Only some of them load at startup. At launch, Claude Code loads the CLAUDE.md and CLAUDE.local.md files found in the directory hierarchy above the working directory. Files of those kinds that sit in subdirectories load on demand instead. (CLAUDE.md holds persistent instructions for Claude, and CLAUDE.local.md holds your personal, project-specific ones.) So if you start Claude Code inside one package of the monorepo, a CLAUDE.md at the repository root above it is loaded at launch, while a CLAUDE.md in a nested folder beneath your working directory is loaded on demand.